A team that would prefer not to copy, store and track a secret for its Claude API calls has a choice to make, since Claude Platform offers authentication methods that use no key. Picking one of them can remove the need to create anything on the Claude Console's API keys page. The key-based route remains available as one method among these, and its credential is the Developer API key.